**I'm setting up my first C++ file for the Zoom Video SDK on Linux. What do I include to create the SDK object and get its main interface and event callbacks?**

Three headers cover that, as listed in the Linux API reference of the Zoom plugin in Anthropic's knowledge-work-plugins repository:

```cpp
#include "zoom_video_sdk_api.h"              // CreateZoomVideoSDKObj, DestroyZoomVideoSDKObj
#include "zoom_video_sdk_interface.h"        // IZoomVideoSDK
#include "zoom_video_sdk_delegate_interface.h" // IZoomVideoSDKDelegate
```

`zoom_video_sdk_api.h` supplies `CreateZoomVideoSDKObj` and `DestroyZoomVideoSDKObj`. From `zoom_video_sdk_interface.h` you get `IZoomVideoSDK`, the main singleton object, which covers session creation, callbacks and features. The third, `zoom_video_sdk_delegate_interface.h`, provides `IZoomVideoSDKDelegate`, the interface that carries event callbacks for session events.